**Q: Am I right that when Warp's agents change their own instructions, the change can go through an ordinary pull request like any code change?**

A: Correct. In Warp's self-improvement loop, an agent's instructions live in skills, which are plain files, and agents are extremely good at updating plain files. An outer "improver" skill proposes edits to the inner skill, the one that holds the domain knowledge for the task. Those edits are reviewable, approvable and mergeable, so they can flow through a normal PR/code-review workflow. The improvement takes effect after the merge: once an edit is merged, the next run of the inner skill inherits it.